Cancelling an email uses a tool called `cancel-email`, copying a template uses `duplicate-template`, and reviewing an automation's runs uses `get-automation-runs`. The same hyphenated verb-noun pattern appears in `add-contact-to-segment`, `compose-broadcast` and `compose-template`, and in creation tools such as `create-api-key`, `create-automation`, `create-broadcast`, `create-contact-import`, `create-domain-claim` and `create-webhook`. All of these tools belong to the Resend connector, the MCP server for the Resend email platform in the Claude marketplace.